**Writing a pre-migration checklist for Sonnet 5.6. Which doc covers the settings that get rejected?**

Use "Request requirements" in the Claude Sonnet 5.6 migration guide. The direct link is https://platform.claude.com/docs/en/models/sonnet-5-6/migration-guide#request-requirements.

It covers the request settings that can produce a 400 error on `claude-sonnet-5-6`, such as forced tool use, prefill, and sampling parameters. Build your checklist from that page itself, because those three are named as examples and may not be everything it lists. The migration guide as a whole is about moving code from an earlier model to Claude Sonnet 5.6, so it is worth reading the rest while you plan the move.